**Eight accounts to allow for an EFS bucket on Google Cloud**

Eight addresses must be allowed before the Terraform setup for Enterprise Frontier Safeguards (beta) customer-owned storage can make its grants in a Google Cloud organization with domain-restricted sharing turned on. One is your own: the account that uses the bucket's key is the project's Cloud Storage service agent, so project 123456789012 allows `service-123456789012@gs-project-accounts.iam.gserviceaccount.com`. The remaining seven belong to Anthropic and end in `@anthropic-storage-us.iam.gserviceaccount.com`. Their names are `anthropic-efs-review`, `anthropic-efs-transcripts`, `anthropic-efs-verify`, `anthropic-efs-media-erasure`, `anthropic-efs-maintenance`, `anthropic-efs-read` and `anthropic-efs-ingest`.